**Users need to copy a shell command while my agent is still working. What's the reliable way to get it on screen?**

Give Claude a tool that sends the user a message, and display what Claude passes to that tool. That is the route for any exact text, such as code, that has to appear during a turn.

Progress updates (beta) are the wrong channel for it. On supported models such as Claude Fable 5.1 and Claude Sonnet 5.6, these notes between tool calls arrive as `thinking` blocks, and the text you receive is a summary of the note, normally a sentence or two. A summary suits a status line like "Checking the build config", but you can't count on it to reproduce a command character for character.